Staring at an empty chat bar, a first-time product lead knows she wants a comparison of two rivals for Monday's planning meeting but not how to phrase the request. Her first attempt, "tell me about our competitors," felt too loose to send.

Claude Cowork can run a competitive teardown from one well-scoped prompt. With her working folder of product documents selected in Cowork's chat bar, she can copy this and replace Acme and Northwind with her own rivals:

```
Build a competitive teardown of Acme and Northwind against us. Browse their product, docs, changelog, pricing page, and recent reviews, and produce a feature and positioning matrix. Call out where we clearly win, where we're exposed, and everything they shipped last quarter that we haven't answered.
```

The prompt works with or without the Product Management plugin. Claude writes the matrix and gap brief back to her folder.